The **tres-data-collection-commit** skill in the TRES Finance plugin for Claude Code tells Claude to follow its steps in order and not to skip the user-selection steps. Those steps ask whether to collect full data or balances only, and whether to cover all wallets or specific ones. The stated reason is that "the whole point of this skill is to capture the user's collection intent before firing the mutation." The mutation in question is `triggerCommit`, the GraphQL operation that starts on-chain data collection in Tres Finance.